**Q: Can I pull per-person Claude Code numbers into a spreadsheet?**

You can. The Usage tab of Claude Code analytics has an individual usage view that lists every team member's email address next to the total lines of code that person has accepted in the current month. To look at one person, search for that user. To get the list as a file, click the "Export" button, which generates a CSV containing members' email addresses and total lines of code. On Team and Enterprise plans, an Owner or Primary Owner reaches the tab through **Analytics > Claude Code**. If someone is missing from the reports, have them run `claude update`, since version 2.0.28 is the first Claude Code version to support this feature.